**Q: In Anthropic's Cowork demo with Silvern Capital, the legal team seemed to be using something other than Cowork. What was it, and is Silvern a real firm?**

The legal team was working in Thomson Reuters CoCounsel Legal. Anthropic describes it as a purpose-built legal agent that was reimagined from the ground up using the Claude Agent SDK. Most of the other teams in the demo were working in Cowork. Silvern Capital is not a real firm: Anthropic identifies it as a fictional company. The demo accompanied Anthropic's February 24, 2026 announcement of updates to Cowork and plugins for enterprise teams.